Appended messages, meaning everything added to the history after a Claude API on-demand compaction request (beta `compact-2026-09-04`) was sent, stay in place when the resulting `compaction` block is adopted. Adoption swaps only the summarized messages for the block. The `thinking` blocks in the newer turns remain too, and under preserved thinking, where the API checks a replayed block against the conversation before it, they keep verifying. This assumes a model that can read that thinking, no edits to anything already sent, `system` and `tools` unchanged from the compaction request, and every compaction since the thinking was produced having run on a model with preserved thinking.